**Background compaction after an empty-handed response**

Background compaction, the Messages API beta that summarizes while a conversation continues, allows one compaction request at a time: another may start only after the current one is swapped in or has failed. A response with no compaction block counts as a failure, so it ends the wait. In this Python fragment, `pending` holds the future for the compaction request, and `swap_in` edits `history` only when `stop_reason` is `"compaction"`:

```python
if pending is not None and pending.done():
    swap_in(history, pending.result(), sent)
    pending = None
```

`pending` is cleared either way, which frees the program to request a new summary.